The Admin role is required to view an app's sign-in connections in the Claude Console. A sign-in connection is the record of a lasting link between an app and a user's Claude account, part of the beta for signing in with Claude. An admin opens the app from the OAuth apps page at `https://platform.claude.com/customers/oauth-apps`, where two of the app's tabs, **Overview** and **User events**, show connections.